Fin, the AI agent that Intercom built on Claude, has two headline resolution figures in Anthropic's Intercom case study. At the top end, Fin resolved up to 86% of a customer's support volume with human-quality, personalized responses. On average, it reached a 51% resolution rate out of the box, meaning before any customization or tuning had been done. The 86% number is an upper figure, while 51% is the average starting point.